**`organization_mcp_servers_disabled`**

`organization_mcp_servers_disabled` is the error code with which a Messages API request fails when it includes `mcp_servers` and the organization's **Allow access to the MCP connector** setting is off in the Claude Console. The MCP connector is the beta feature that connects Claude to remote Model Context Protocol (MCP) servers. The same setting has two other effects while off. In a message batch, each request that includes `mcp_servers` gets an `errored` result. In Claude Managed Agents, sessions can't use MCP servers.